**Q: Is it true that I don't have to start from a blank page in OpenArt, and that I can rework a successful video for another language?**

Yes on both counts. OpenArt, the AI video agent platform powered by Claude, lets you begin with ready-made presets. Once you find something that works, you can turn it into variants. OpenArt's Claude Marketplace listing names four things a variant can target: new products, formats, audiences and languages. A version of a successful video in another language fits the last of these. The listing puts this workflow under the heading "Start fast, scale fast".